# Decision guide: should a failed Create Workspace request be sent again?

The Claude API's Create Workspace endpoint (`POST /v1/organizations/workspaces`) fails in ways that call for different responses. The value of `error.details.error_code` decides what to do, because two errors with the same HTTP status can need opposite handling. In the entries below, the External Key is the customer-managed encryption key configuration named in `external_key_id`.

**Send it again**

- `external_key_changed` (HTTP 409): the external key changed while the request was validating it. Repeat the request.
- `external_key_validation_timed_out` (HTTP 400): Anthropic's validation of the External Key did not finish in time, and the request was refused. Wait a moment first, then repeat it.

**Read the message first**

- `external_key_validation_failed` (HTTP 400): the External Key failed Anthropic's validation, so the request was refused. The message states the reason, if there is one.
- `workspace_policy_violation` (HTTP 400): the request breaks the organization's Workspace Policy. The message names the rule that was broken. An organization admin can view the policy in the Console and change it there.

**Don't repeat the create**

- `workspace_created_incomplete` (HTTP 503): the Workspace already exists. Some of what the request asked for did not take effect, or may not have. Follow the error's `message`, which says what to do with the Workspace at `workspace_id`.

Two entries go against a common habit of retrying by status. The validation timeout is a 400 that is meant to be retried after a pause, and the incomplete creation is a 503 after which the create request must not be sent again.